Version 5.5 and version 5.6 cover different sets of current Claude families. The 5.5 models are `claude-opus-5-5`, `claude-sonnet-5-5` and `claude-haiku-5-5`. The 5.6 models are `claude-opus-5-6` and `claude-sonnet-5-6`, with no 5.6 entry for Haiku, Fable or Mythos. All five of these models are Active on the Claude API, each with a 1M-token context window and 128K max output.